One hour, expressed as `3600` seconds, is the default token lifetime in Claude Platform's Workload Identity Federation. A developer who wants a different duration can go as low as 1 minute or as high as 24 hours, written as a whole number from `60` to `86400`. A request that asks for anything shorter or longer is rejected by Anthropic when it is made. The field that carries this number is `token_lifetime_seconds`.